Oak National Academy's misconception graph holds known pupil misconceptions, and a teacher preparing a topic may want to see them together with how each error shows up and what to do in response. The Oak National Academy plugin for Claude has a component that draws on the graph for this, pairing each misconception with the way the error appears and a concrete teacher response. It is listed as `misconception-miner`.